**What to keep from the authorization request for the code exchange**

Two values from the start of a Claude Platform OAuth (beta) flow are needed again at the end: the `redirect_uri` that the app sent, unchanged, and the PKCE `code_verifier` behind its code challenge. The app posts both to `https://auth.claude.com/v1/oauth/token` with the `code` that arrived on the callback. It proves its identity with `client_id`, `client_assertion_type`, and `client_assertion`, a JWT that its identity provider issues. The request is marked as a code exchange by `grant_type` with the value `authorization_code`.